Checking a teammate's edit to an environment file shouldn't alter the Claude API environment itself. What you want is a listing of the differences, field by field, plus the fields of anything new, from a command that stops there. With `ant` CLI 1.30.0 or later, `ant apply` offers that detailed plan in two ways. In an interactive terminal you can answer `d` (details) at the approval prompt. To have the plan printed and the command exit with nothing changed, pass the `--dry-run` flag.